A security-minded lead at a ticketing startup suspects that some endpoints let anyone in. His habit is to open each handler file, ask Claude about it, and paste the answers into a spreadsheet, half of which later turn out to be false alarms.

In Claude Code, a dynamic workflow handles this better. It is a script, written by Claude, that runs many subagents at once. For auditing a set of files for one problem, the workflow sends out one agent per file, gathers what they report, and then verifies those findings. He asks for it like this:

```text
use a workflow to audit every route handler under src/routes/ for missing authentication checks, and adversarially verify each finding before reporting it
```

The final clause addresses his false alarms, since each finding is challenged before it reaches him. Dynamic workflows come with all paid plans; on Pro he enables them in the Dynamic workflows row of `/config`.